**A late edit that rides on an old approval**

Sofia's team keeps approvals across pushes to save reviewers' time. Then someone pushed a `CODEOWNERS` edit after approval, and the old approval still counted. In Claude Approvals this can happen when the policy reuses approvals (the `reuse` key) and a push adds a change to a protected file, one that controls how pull requests are reviewed.

She stops it by adding a rule for those files to the root `.claude/approvals.yml`, omitting `reuse` from that rule only:

```yaml
# in .claude/approvals.yml, under rules
  - purpose: "Earlier approvals stop counting when a push adds a change to these files."
    paths: ["**/.claude/**", "REVIEW.md", "**/CODEOWNERS", "**/.gitmodules", "**/.gitattributes"]
    nested: inherit
    verdict: { claude: comments, seats: 1 }
```

`nested: inherit` keeps it in force under policy files in subdirectories. The rule works only once the policy containing it is enforced. If an organization policy exists, the rule belongs there instead.